**Is `anthropic-version` mandatory when I delete an RBAC group via the Claude API? I've always treated it as required.**

On the Delete RBAC Group endpoint it is optional. The endpoint, `DELETE /v1/organizations/rbac_groups/{rbac_group_id}`, accepts `anthropic-version` as an optional string header. Anthropic's example request does send it, with the value `2026-10-21`:

```bash
curl https://api.anthropic.com/v1/organizations/rbac_groups/$RBAC_GROUP_ID \
    -X DELETE \
    -H 'anthropic-version: 2026-10-21' \
    -H "Authorization: Bearer $ANTHROPIC_API_KEY"
```

This beta endpoint belongs to the RBAC Groups API, which only Claude Enterprise organizations can use. It won't delete identity-provider groups (source type `"scim"`) while a directory is connected.